Three teammates at a food-truck startup disagree about how to take payments. One wants an app that talks to a card reader at the window, another wants a pay button on the pre-order page, and the third wants the server to handle everything.

Choosing between such routes is what the decision framework in the SumUp plugin for Claude is for. The framework helps developers pick the right SumUp integration path across three kinds of work: building in-person point-of-sale (POS) apps with card readers, embedding online checkout widgets, and orchestrating payments server-side via API. Each teammate's idea matches one of those cases. They ask Claude to help build a SumUp integration, and the plugin, according to its marketplace listing, identifies the right path.